**`rds-global-bundle.pem` in the Claude apps gateway image**

`rds-global-bundle.pem` is the AWS RDS certificate bundle, which the Claude apps gateway image uses as the trust anchor for `sslmode=verify-full` in its Postgres connection string. AWS rotates the bundle, so Anthropic's AWS example (not a supported production deployment) downloads it into the build context for every build:

```bash
curl -fL --proto '=https' -o rds-global-bundle.pem \
  https://truststore.pki.rds.amazonaws.com/global/global-bundle.pem
```

A custom Dockerfile needs two lines to copy and trust it:

```dockerfile
COPY rds-global-bundle.pem /etc/claude/rds-global-bundle.pem
ENV NODE_EXTRA_CA_CERTS=/etc/claude/rds-global-bundle.pem
```